Before linking her clinic's booking mailbox to an assistant, a physiotherapist wants a plain answer to one question: what will it be able to look at? Her account is with Titan, and the Titan Email plugin's listing in the Claude marketplace spells out the read access of Titan MCP, the integration that connects Claude to a Titan business email account. Claude can read her email, which covers searching it, opening individual messages and whole threads, and browsing folders and labels. It can also read her calendar availability, her tasks and her contacts. Reading is only part of the access, since Titan MCP lets Claude make changes too, such as sending email. The listing adds that availability depends on the user's Titan plan, which varies by provider.